**Q: What kinds of tools does Claude Code have? I want a model to follow for my own agent's tool set.**

Claude Code has generic, flexible tools. They include:

- `bash`: run any command
- `read`: read any file
- `write`: create any file
- `edit`: modify files
- `glob`: find files
- `grep`: search file contents

Each one is a basic operation that isn't tied to a particular programming job. This makes Claude Code a demonstration of the main principle for agent design with Claude: provide reasonably abstract tools instead of hyper-specialized ones. Claude figures out how to use these basic tools to accomplish complex tasks such as refactoring code or installing dependencies. The six above are examples, and Claude Code has others, including LS and WebFetch.